# Side by side: a team deploy pipeline and an organization admin pipeline

Two pipelines can both run the Anthropic Terraform provider on the Claude API through Workload Identity Federation and still have very different reach. The difference lies in the federation rule, which grants a scope, and in the service account that the rule targets.

| | Team deploy pipeline | Organization admin pipeline |
|---|---|---|
| Rule scope | `workspace:developer` | `org:admin` |
| Where the rule is created | Terraform works | Claude Console |
| Account's `organization_role` | `developer`, the default | `admin` |
| Manages | Resources inside its workspace | Organization resources, within the federation permissions and constraints |

The team pipeline cannot touch organization resources. A GitHub Actions workflow under `oauth_scope = "workspace:developer"` is unable to manage the workspace, service account, federation issuer, or federation rule that define its own identity.

The admin pipeline needs both of its settings at once. A federated token is allowed only what the rule's `oauth_scope` and the account's `organization_role` both allow. An `org:admin` rule aimed at an account with the `developer` role is therefore not enough. This is easy to miss, because `organization_role` is an optional argument of `anthropic_service_account`, and omitting it yields `developer`.

A tempting shortcut is to skip federation and leave a long-lived organization admin credential on a shared runner. Avoid it. Other code in the same Terraform configuration, namely provisioners, external data sources, and other providers, can read credentials out of the environment.